**Moving from the Messages API to Managed Agents: do my file blocks carry over?**

*My current code sends `container_upload`, `image` and `document` blocks with a `file_id`.*

Two of the three do. The Claude Files API is available on every model and works with both products, but the blocks that take a `file_id` are not identical:

| Product | Blocks that accept a `file_id` |
| --- | --- |
| Messages API request | `document`, `image`, `container_upload` |
| Managed Agents `user.message` event | `image`, `document` |

`container_upload` belongs to the Messages API list only. To put an uploaded file inside a Managed Agents session's sandbox, mount it as a session resource, where it appears read-only under `/mnt/session/uploads`.